**Latency, tokens and cost by prompting technique in a recorded Text to SQL run**

The recorded Promptfoo run in the Claude Cookbook guide "Text to SQL with Claude" (September 23, 2024) covered two older models, Claude 3 Haiku and Claude 3.5 Sonnet. For both, each added prompting technique raised latency, tokens and cost. Claude 3.5 Sonnet's figures were:

| Prompt | Avg. latency | Avg. tokens | Cost |
|---|---|---|---|
| Basic | 1887 | 309 | 0.020 |
| Few-shot (examples) | 2297 | 496 | 0.024 |
| Chain-of-thought (reasoning) + few-shot | 3900 | 765 | 0.041 |
| RAG (schema retrieval) + few-shot + chain-of-thought | 4614 | 984 | 0.050 |

The values are hardcoded, so current models require a new evaluation.